**Many calls spent, nothing returned to the user**

A coding agent built on the Claude API keeps re-running tests and editing files, and the application's counter finally ends the task. The user receives nothing, because the model had no way of knowing that the end was near. The counter can stay, since a loop at risk of never finishing needs one. What is missing is a notice one turn earlier saying that the next call is the last, so the model answers with what it has. The counter is a cap on calls per task, and the notice is a last-call message.